Only pushes to a repository's main branch should deploy: on the Claude API, that policy becomes four claims, `repository_id`, `repository_owner_id`, `ref = "refs/heads/main"` and `event_name = "push"`, placed under `match = { claims = { ... } }`. Claims are used because GitHub Actions doesn't write the token subject in a single format. A matching run trades its OIDC token for a short-lived access token acting as the service account in `target = { service_account = { service_account_id = ... } }`. With `name`, `issuer_id`, `workspace_id` and `oauth_scope = "workspace:developer"` added, this is an `anthropic_federation_rule` in the Anthropic Terraform provider.